# Troubleshooting guide: the iMessage assistant does not answer

The iMessage channel plugin for Claude Code, from `anthropics/claude-plugins-official`, filters incoming texts according to `~/.claude/channels/imessage/access.json`. When a message gets no reply, the following questions point to the setting responsible.

**Does the file exist?** An absent `access.json` is equivalent to the `allowlist` policy with empty lists. In that state only self-chat, meaning texts you send to yourself, reaches the assistant.

**Is the sender listed?** The top-level `allowFrom` array holds the handle addresses allowed to reach the assistant. A handle address is either a phone number in `+country` format, with the `+` kept and no spaces or dashes, or an Apple ID email. Add a missing one with:

```
/imessage:access allow +15551234567
/imessage:access allow friend@icloud.com
```

**What does `dmPolicy` say?** This key determines the treatment of texts from senders who are not in `allowFrom`. Because the plugin reads your personal `chat.db`, it defaults to `"allowlist"`, which drops such texts silently. Under `pairing`, the sender gets a pairing code and the message is dropped; every contact who texts the Mac receives one, so that value suits only a number that very few people have. Under `disabled`, everything except self-chat is dropped. Self-chat bypasses the policy in all three cases.

**Was the message sent in an enabled group?** Look at the group's `requireMention` value. When it is `true`, the assistant answers only messages that match a regex in `mentionPatterns`. The `@Name` highlight in a group chat is presentational styling, since iMessage has no structured @mentions, and a regex match is the only trigger.